**Q: I'm about to create the Azure Key Vault key for Claude's customer-managed encryption. If I pick a name that's taken, I just get a second key, don't I?**

No, you won't get a separate key. When `az keyvault key create` receives a name that a key in the vault already has, it adds a new version to that existing key. For Claude customer-managed encryption keys (CMEK), give `--name` a value that no other key in the vault uses.

If you actually want to use a key you already have, skip the create command. Add the organization tag, `anthropic-org-<ORGANIZATION_UUID>=true`, to the existing key first, where `<ORGANIZATION_UUID>` is your Anthropic organization ID in lowercase. That key must be one of the supported types.